A fallback model's answer may not reflect the effort or thinking that you asked for, and nothing in the form of an error warns you. Under the Claude API's server-side fallback beta, which hands refused requests to another model, an unsupported value is replaced silently by the fallback model's own default. The fix is to specify effort or thinking for that model on its entry in the `fallbacks` list.